**Q: I'm trying Anthropic's single-agent-loop-kit. After Claude turns one of my subagents into a tool and runs the eval, it decides by itself whether to keep the change, right?**

No, the decision is yours. Step 4 of the kit's skill, "Keep a subagent, called as a tool", ends with a Decide stage, and that stage only sets out what Claude recommends at the check-in. In its words, "The person makes the call."

Claude sorts the eval comparison against the last kept variant into one of four outcomes:

- **Holds:** recommend keeping the tool.
- **Unclear:** recommend more reps.
- **Worse:** read the traces first, then recommend a fix.
- **Still worse after a fix:** recommend reverting to the handoff.

You then choose, and your decision is recorded in `PLAN.md` with the numbers.